**How a customer contains what your app can charge them**

While approving your OAuth app, a customer can set a monthly spend cap for it. That cap, along with the monthly spend limit of the customer's whole Claude organization, applies to each Claude API request your app bills to them, and reaching either one gets the request refused. The limits you chose for your own organization or its workspaces play no part in those requests. This division of controls is how Linked billing, a beta Claude Platform OAuth feature, handles spending.